Explanatory text attached to a JSON schema can go unused when OpenAI SDK code calls Claude. Anthropic's OpenAI SDK compatibility layer disregards `response_format.json_schema.description`, and the place for the text is a `description` within `schema`. The format type is constrained too. Code that asks for `json_object`, `text`, or anything else besides `json_schema` with `strict: true` gets a 400 error, and the schema is subject to the structured outputs JSON Schema limitations. All of these rules belong to `response_format`.